**Q: Are there quick keys in Claude Code's settings screens? Mainly I want to search, see which of my skills use the most tokens, and reload usage when it errors out.**

All three have default single-key shortcuts in Claude Code's `Settings` keybinding context, the set of bindings for the settings menu.

Press / to enter search mode, which runs `settings:search`. Pressing T runs `settings:sortByTokens`, which toggles sorting the `/skills` list by token count. If usage data fails to load, R runs `settings:retry` and retries loading it.

To use different keys, run `/keybindings` and add a block with `"context": "Settings"` to `~/.claude/keybindings.json`, mapping your chosen keystrokes to those action names.